**Q: My MCP server's hostname returns one public IP and one internal `10.x` address. I figured claude.ai would just pick the public one. Which addresses does it actually refuse?**

It won't pick the public one. For a claude.ai connector, every address the hostname returns must be globally routable, so a mix of public and non-public addresses is rejected outright with "Couldn't reach the MCP server." Claude refuses the connection when the hostname resolves to:

- a private address in `10.0.0.0/8`, `172.16.0.0/12`, or `192.168.0.0/16`
- a carrier-grade NAT address in `100.64.0.0/10`
- a loopback or link-local address
- any combination of public and non-public addresses, which is your case

Make sure public DNS returns only globally routable addresses for that hostname.